**I'm new to Claude Code. I had Claude run `touch ~/sandbox-probe` to test Bash sandboxing, and now there's a `sandbox-probe` file sitting in my home folder. What do I do?**

A working sandbox blocks that command, so the file shouldn't have been created. Delete `~/sandbox-probe` first. Then type `/sandbox` in Claude Code and check two things: that sandboxing is on, and that the programs it needs are installed. On Linux and WSL2 you install bubblewrap and socat. When a required program is missing, the panel shows only a **Dependencies** tab that marks it; install it and restart Claude Code.

When you repeat the test, use the Manual permission mode, start from a project folder other than your home folder, and answer **No** to any unsandboxed rerun.